**I keep seeing the phrase "AI Meeting Data Layer" attached to Grain. Am I right that it's basically the meeting material Claude draws on?**

Yes. Grain's listing in the Claude marketplace says that Grain builds an "AI Meeting Data Layer" made of three things: transcripts, notes and enriched context. Claude uses that layer to power the user's work. In the listing's description, the division of labor is that Grain captures and transcribes the meetings and assembles the data layer, while Claude works from it when you ask for something, such as a proposal that draws on earlier calls with a client.